Two copies of a ski resort's lift-status agent run on self-hosted Claude Managed Agents servers: a scratch copy that holds its data in memory and a staging copy backed by PostgreSQL. The developer wants to know which one must be given a key of its own.

The store decides whether `server.api_key` (environment variable `CMA_SERVER__API_KEY`), the server API key, is mandatory. The setting has no default. The staging copy uses `store.backend: postgres`, so the key is required there, with one exception: it can be left out when `auth.refuse_server_api_key` is `true`.

The scratch copy uses `store.backend: memory` and can go without. Given no key, that server generates one, saves it in a file, and writes the file's path to its log, which is where the developer should look. Credentials never go in the settings file, so the staging key is supplied through `CMA_SERVER__API_KEY`.